**Instrumenting a Claude API client so that message thread failures become visible**

A message thread (the `thread` request field) keeps later calls small by sending only new messages. Its failures may raise nothing. If a continue, meaning a call that carries on the thread, cannot proceed, the full conversation goes out again, which costs more time than never using a thread. An SDK helper may perform that resend, or abandon the thread, while the application sees no error. Request size is the signal to record.

Log one row per request sent, failed continues and retries included: its position in the conversation, its bytes, and its time to first token (TTFT). Then summarize with the application's own code:

```python
from statistics import median

def summarize(rows, large_bytes):
    later = [r for r in rows if r["position"] > 1]
    return {
        "median_ttft": median(r["ttft"] for r in later),
        "median_bytes": median(r["bytes"] for r in later),
        "large_later_requests": sum(r["bytes"] >= large_bytes for r in later),
    }
```

The row keys and the `large_bytes` threshold are the application's choices, not API names.

Three habits make the summary trustworthy:

- Read TTFT over the calls after the first, and leave the failures and retries in the sample.
- Show bytes per call beside TTFT. Seconds vary much more than bytes.
- Attach the count of large later requests to every timing that is reported.

While adding the logging, look at how the client repeats calls. A client retry or a hedged request sends one call twice, and that clashes with a thread. Each latency technique in the client needs to be compared with the thread's field rules and unsupported features.